**Looking up one spend limit increase request by ID**

A developer who holds the ID of a spend limit increase request and wants to read that record sends a GET call to the Claude API at `https://api.anthropic.com`. The path begins with `/v1/organizations/spend_limit_increase_requests/` and ends with the ID:

```
GET /v1/organizations/spend_limit_increase_requests/{spend_limit_increase_request_id}
```

What comes back describes that one request only. The Claude API reference calls this operation Get Spend Limit Increase Request.